**Thirty playbooks, one context window**

A hotel group's operations assistant needs separate playbooks for check-in disputes, banquet planning, lost property and many other tasks. The developer fears that installing thirty of them will fill Claude's context before a staff member types a word.

With Agent Skills, each playbook becomes a Skill, a directory whose main file is `SKILL.md`. The part that is always loaded is Level 1, the metadata: the `name` and `description` in the file's YAML frontmatter. Claude loads this metadata at startup and includes it in the system prompt, at about 100 tokens per Skill.

Until a Skill is triggered, only its name and description occupy context, so many Skills can be installed without a context penalty. The developer can install all thirty. The banquet instructions stay on the filesystem until a request matches that Skill's description, at which point Claude reads them.